# Two dates that change Auto mode review on an LLM gateway

Auto mode in Claude Desktop depends on a safety check that blocks actions it judges risky. On an LLM gateway, either the model provider performs that review or, temporarily, Claude Code's built-in safety check does. The **Server-side Auto mode checks** setting (`inferenceGatewayAutoModeServerChecks`) selects the built-in check when it is `false`. Two dates in 2027 limit that choice.

The first is January 6, 2027. From that day, Claude Desktop 19.9903.1 or later warns users on devices where the key is `false` and Auto mode is allowed. An administrator clears the warning by removing the key once the Auto mode check test passes, or by turning off **Allow Auto mode**. Setting `disableConfigDeprecationWarnings` to `true` conceals it, but only until 24 hours before the built-in check ends.

The second is February 16, 2027, when the built-in check ends for all organizations. Afterward, version 19.9903.1 or later requests the provider's review even where the setting is off, with one exception: the review of shell commands in **Manual** mode. The setting is deprecated, and **Allow Auto mode** (`autoModeEnabled`) takes its place.

What gets sent after that date depends on `autoModeEnabled`. While Auto mode is allowed, the review is requested by sessions in Auto mode and by Code sessions in **Plan** mode. Sessions in other permission modes, **Manual** among them, request it too when Claude can act in a browser or the preview pane. Every such request carries session details, such as folder paths and a user name, in the `safeguards` field, and both the gateway and the provider receive them.

With `autoModeEnabled` at `false`, Auto mode disappears from both tabs. Code sessions stop sending these requests after each user quits and reopens the app. Claude tab sessions stop only when **Server-side Auto mode checks** is off as well.